Requiring two signals to agree sounds careful, but it would miss turns that a safety classifier declined in Claude Managed Agents, where refusal support is in beta. One signal can say refusal while the other doesn't, so the correct test accepts either. The Python below takes `idle_event`, the event as a dict, collects both values and looks for the word once:

```python
reason_type = (idle_event.get("stop_reason") or {}).get("type")
details_type = (idle_event.get("stop_details") or {}).get("type")

refused = "refusal" in (reason_type, details_type)
```

Both values come from the `session.status_idle` event, where they are named `stop_reason.type` and `stop_details.type`.